**Costing when the ERP has no standard cost**

Last purchase price is the first choice for plants on Infor M3, because that ERP supplies no standard cost. The rule is part of `quote-build`, the quoting skill in the Claude for Manufacturing plugin, which reads costs from NetSuite or Infor M3. The cost map in the plant profile decides which ERP field each cost is taken from. One safeguard covers both systems: when a field's value equals the sell price, the skill does not accept it as a cost.